**Q: At what point do I fix the pass mark when I'm using an eval to make my Claude API app cheaper? Before running anything, or once I see scores?**

Before round 1. The pass mark is the quality floor, the score that each cell (one model tier at one effort level) must clear to count as acceptable. Pre-register it: write the number and its rationale down ahead of the first round of the search. One reasonable choice is the best score among the repeats of your baseline, meaning the older model and prompt you are migrating from. What you must never do is wait for results and then read off the baseline mean as the floor. The pass and fail decisions that steer the model × effort search depend on a floor that was already fixed.